**What message does an MCP server send when its tools change, and what counts as a change?**

The method is `notifications/tools/list_changed`. In Model Context Protocol (MCP) version 2026-07-28, the server delivers it on the stream that the client opened with `subscriptions/listen`, and only after acknowledging that subscription:

```json
{
  "jsonrpc": "2.0",
  "method": "notifications/tools/list_changed",
  "params": {
    "_meta": {
      "io.modelcontextprotocol/subscriptionId": 4
    }
  }
}
```

It is triggered when the server's available tools change. Examples are new functionality becoming available, existing tools being modified, or tools becoming temporarily unavailable, so it covers more than additions. In this example the message carries only the subscription ID and no tool details. A client typically follows up with a `tools/list` request to see the updated list.